**A slow tool that must return references to tools**

Some calls cannot use the "answer now, deliver later" pattern of the Claude API's async tools. When a tool's output includes `tool_reference` blocks, the application waits for the tool to complete and replies once: a single final result, sent as the first result of the call. The reason is that running results and late results both exclude `tool_reference` blocks. Apart from that exclusion, their `content` follows the same rules as an ordinary `tool_result`.